**Need the automatic tool prompt sizes for Opus 4.5 through Opus 5.6, default tool choice. Numbers, please.**

The default `tool_choice` on the Claude API is `auto`, which shares its count with `none`. With at least one tool in the request, the system prompt that the API adds to enable tool use has these sizes:

| Model | Tokens (`auto`, `none`) |
| :---- | :---- |
| Claude Opus 5.6 | 285 |
| Claude Opus 5.5 | 286 |
| Claude Opus 5 | 286 |
| Claude Opus 4.8 | 290 |
| Claude Opus 4.7 | 675 |
| Claude Opus 4.6 | 497 |
| Claude Opus 4.5 | 496 |

Claude Opus 4.7 is the largest of the seven. These figures leave out your tool definitions and the `tool_use` and `tool_result` blocks, which add their own tokens.